A group's first connector is among the higher-leverage things to enable during a Claude Enterprise rollout. Connectors give Claude access to other applications, for example a drive, wiki or ticket tracker. A team that connects one of its tools early has live context to work with from day one, and that can drive early adoption of Claude within the group.